A verified organization moving a Claude Mythos 5 workload onto Amazon Bedrock has to change the string that selects the model. Bedrock adds an `anthropic.` prefix, so the ID there reads `anthropic.claude-mythos-5`. No prefix appears on Microsoft Foundry, on the Claude API, or on either the Google managed or the Anthropic managed version of Claude Models on Google Cloud, all of which use `claude-mythos-5`.